**Should every integration handle `server_timeout`, and is the content complete when it shows up?**

Only integrations that use Resumable Messages will see it. That beta feature of the Claude Messages API lets one turn span several requests, and a request has to enable it to receive `stop_reason: "server_timeout"`. The value means the API ended the request at or before its server timeout. As for completeness, treat the response as truncated: `content` holds only the complete blocks, so it shouldn't be used as the finished answer. To find out whether you can pick the turn back up, check the `type` of `stop_details.resumption`, where `available` means a token for resuming is present.